**Where inputs, outputs, and inference run**

International data locality is supported when the inputs sent to a model, the outputs it returns, and the inference itself all run inside an AWS security boundary under the customer's control. Anthropic states that this is how one of its Claude API options on AWS works. That option, in which AWS fully manages the Claude models, is called Claude on Amazon Bedrock.